Fifty iterations is the limit, and "COMPLETE" is the phrase that signals completion, in this command for building a todo REST API with Claude Code:

```bash
/ralph-loop "Build a REST API for todos. Requirements: CRUD operations, input validation, tests. Output <promise>COMPLETE</promise> when done." --completion-promise "COMPLETE" --max-iterations 50
```

Inside the prompt the phrase is wrapped in `<promise>` tags, while the option value is the bare word. The expected course is iterative implementation, test runs, bug fixes drawn from test output, and the promise once every requirement is met. Both the command and that expectation come from the Quick Start of Anthropic's Ralph Loop plugin README.